A published Claude for Manufacturing dashboard is still a page the plugin produced, so the usual page rules hold. It uses the house style from `artifact-style.md` with no new palette. The freshness banner comes first and is never a footnote; only a safety-flagged record or a blocked safety status may sit above it. Every number, including each trend point and each count in the header, is printed from a computation listed in the figures block, per `computed-figures.md`. Each count also has an example row.